To stay on the company's self-hosted Claude Managed Agents server, a developer of a podcast-transcription tool wrote a shell alias that appends `--profile cma-server` to every `ant` CLI command. That profile is the one `cma-server-admin login` writes after sign-in through the identity provider.

The alias leaves a gap. `ant beta:worker` commands ignore `--profile`, so they reach the self-hosted server through the environment variable `ANTHROPIC_BASE_URL`, set to the URL that `login` used:

```bash
export ANTHROPIC_BASE_URL=https://cma.example.com
```

Other `ant` commands do use the login profile when passed `--profile cma-server`. Activating the profile is no substitute for the variable either, because those commands stop using the active profile after `ant auth logout`. Without the variable, a request and any key in it can go to `api.anthropic.com`. She sets it in the terminal kept for this server and passes the flag on non-worker commands.